# Decision guide: Chat, or a task or Code session, in Claude Desktop on 3P

Claude Desktop on third-party (3P) offers Chat for quick questions and drafting, alongside tasks and Code sessions. These questions help match a piece of work to a surface.

**Must Claude change files in one of your folders?** Chat is the wrong choice. Its access to files you attach is read-only. In a conversation inside a project, Claude can list and read files in folders added to that project in Claude Desktop, and that access is read-only as well. Tasks and Code sessions are the surfaces that have access to folders you grant and a code-execution environment.

**Do you need code run against a file?** Chat can do this only when advanced file analysis is on. Claude can then run code in a local sandbox against attached files and, inside a project, against files in the project's folders.

**Do you need a web search?** This need alone doesn't decide the matter. Chat has the same web search options as tasks and Code sessions, and it follows the same approval rules as tasks. Availability depends on your inference provider or on a configured search server.

**Is it a short question or a piece of writing?** Chat fits. Claude gets an intentionally small toolset there and can use nothing else on the machine.

**Check which surface you actually opened.** With Unified Claude on, which is the default in current versions of Claude Desktop, a message sent from the home screen starts a task. Setting `coworkTabEnabled` to `false` does not change this, because tasks are on whenever Unified Claude is. On some devices with an earlier version of Claude Desktop, that message begins a Chat conversation instead.